Legacy ZDR, Anthropic's legacy zero data retention arrangement, does not cover Claude consumer products. Those are the Claude Free, Pro, Max, and Ultra plans. The exclusion holds whichever surface a customer on those plans uses: Claude's web app, desktop app, mobile apps, or Claude Code. For Claude Code, Legacy ZDR applies instead when it runs with API keys from a Commercial organization, one under Anthropic's Commercial Terms of Service.